Two users in a Claude Enterprise organization each set up a scheduled task. The first creates a Cowork scheduled task, and its cloud runs are returned by the Compliance API's remote session list. The second adds an API trigger in the scheduled task form, and most of that task's runs are not returned. The difference is the task type: an API trigger, like a repository or a GitHub event trigger, is one example of what produces a Claude Code cloud scheduled task. A run of such a task can still be listed when it belongs to a project in the new projects experience.